To cut down on manual review and repetitive engineering work, automated code changes at Spotify go through checks before any pull request is opened. Formatting, linting, builds and tests are all run first, so that what reaches reviewers is meant to be valid code that can ship. The component performing this verification, as described in Anthropic's Spotify case study, is the background coding agent that Spotify built on the Claude Agent SDK.